**Q: I'm using Claude to help research a report where mistakes would really matter. How careful do I need to be?**

For critical work, cross-reference the AI's answers with trusted sources instead of relying on them alone. Claude, like other AI models, sometimes hallucinates, meaning that it makes something up, and the wrong answer often looks just like a correct one.

Anthropic's advice is to be skeptical and to double-check specific numbers, dates and citations. If something sounds off, ask follow-up questions. In a report, that means confirming each statistic, each date and each cited paper in a source you trust before it goes into your final text.